A principal on Claude Platform on AWS that can send messages, count tokens, and create, cancel or delete batches, yet cannot upload a file, matches the scope of one managed IAM policy. The same policy omits file deletion, workspace mutation, and the management of skills, user profiles, encryption keys and telemetry destinations. Its grants are `CreateInference`, `CountTokens`, `CreateBatchInference`, `CancelBatchInference`, `DeleteBatchInference`, `CallWithBearerToken`, `Get*` and `List*`. This is `AnthropicInferenceAccess`.